A solo practitioner has abandoned intake forms that present "just two questions," each hiding half a dozen smaller ones. She wants to know how heavy each turn of a setup conversation will be. The cold-start-interview skill of the privacy-legal plugin (anthropics/claude-for-legal) sets a batch-size rule for Claude.

The limit is 2-3 questions per turn, and the skill defines those as answerable prompts, counting subparts. One question with 5 subparts counts as 5 questions, so it would exceed the limit by itself. The skill's test is whether the user can answer without scrolling; if the questions don't fit on one screen, there are too many. It also tells Claude to prefer structured tap-through questions where possible, because those require neither scrolling nor typing.